`type: "disabled"` turns a control off in the Claude API's beta Update Google-Managed Project Data Controls endpoint, and it also clears that control's regional settings. Sent in `cmek`, it switches off the customer-managed encryption key control and removes the key of every region. Sent in `storage`, it switches off the customer-owned storage control and removes the bucket of every region. This body disables only storage:

```json
{ "storage": { "type": "disabled" } }
```